`enabled` and `disabled` are the keys written inside a setting of an agent's `multiagent_20261001` object, the multiagent type in the Anthropic Terraform provider. This Claude Managed Agents agent has delegation targets listed and workflows switched off:

```hcl
multiagent = {
  multiagent_20261001 = {
    subagents = { enabled = { predefined_agents = [...] } }
    workflows = { disabled = {} }
  }
}
```

Under `subagents.enabled`, `predefined_agents` holds the agents to delegate to. Under `workflows.enabled`, a list of the same name and shape holds the agents that a workflow can use.